**Once a Quickchat AI support Agent is live, can I see how it's doing from Claude?**

You can. The Quickchat AI plugin, listed in the Claude marketplace, lets you review three things about your customer support AI Agent: its conversations, its CSAT (customer satisfaction) and its handoffs. According to the listing, you can also triage what needs a human, which means sorting out the cases that a person should deal with. All of this review and triage happens without leaving Claude, through the same plugin that builds the Agent from your website and puts it live.